An insurance-quote comparison tool runs its first analysis on Claude Fable 5.2. For tangled cases, the developer wants to hand the conversation to an Opus model without losing the reasoning done so far, and wonders whether Claude Opus 5.5 or Claude Opus 5.6 should take over.

The answer depends on thinking blocks, the parts of a response that carry the model's reasoning. Claude Opus 5.6 can read thinking blocks from Claude Fable 5.2, Claude Sonnet 5.6, and Claude Mythos 5.2. Claude Opus 5.5 can't read blocks from those three models. So the handoff goes to Claude Opus 5.6, and the conversation keeps its reasoning. A move from Claude Opus 5.5 to Claude Opus 5.6 keeps it too.

The reverse trip differs: the API drops Claude Opus 5.6's own blocks from requests to other models.